A developer at a law firm is reading through a legal research plugin and wants to know how Claude finds out that a running research job has finished, and how often it asks.

In the CoCounsel Legal plugin (anthropics/claude-for-legal repository), the `cocounsel-legal:deep-research` skill for Westlaw Deep Research has Claude poll, meaning that it checks the job's status repeatedly. The call takes the identifier returned when the research was started:

```
legal_research_check_deep_research_status(conversation_id)
```

Claude is told to continue until the response's `is_terminal` field is true. Between polls it must always run a Bash `sleep`, and it must never call the status check back-to-back without sleeping. The skill lists Bash among its allowed tools, alongside `mcp`. It also has Claude wait about 10 seconds before the first status check, because the server is still setting up.